A school district's IT coordinator needs one classroom's conferencing hardware to run a different software release, and she would rather do it from code. In the Zoom Rooms API, as inventoried by the Zoom plugin in the anthropics/knowledge-work-plugins repository, the matching operation is "Change Zoom Rooms app version", with the operation ID `changeZoomRoomsAppVersion`.

```
PUT https://api.zoom.us/v2/rooms/{roomId}/devices/{deviceId}/app_version
```

The method is `PUT`, and the path names a room, a device in it, and then `app_version`. This is one of only two operations under the Zoom Rooms Devices tag; the other, `deleteDevice`, deletes a user device. The plugin's `rooms.md` lists the method, path, summary and operation ID, and directs her to the Zoom API Hub operation page for the exact scopes.